Which beta header do you need in order to run a Claude Managed Agents session against a `self_hosted` environment, where your own worker executes the tool calls? Because self-hosted sandboxes are still in beta on all models, access depends on a beta header, the mechanism Anthropic uses to open experimental features ahead of the standard API. The required value names the product and a date: `managed-agents-2026-04-01`.